A museum curator is writing a wall label about an object whose history is disputed. He fears that an automated checker will deliver a confident ruling where the record is thin, and he wants to see what the prompt says about doubt.

The `/fact-check` command of the research agent in Anthropic's claude-agent-sdk-demos repository ends on this point. After the verification steps and the report template, the last line of `research-agent/.claude/commands/fact-check.md` tells Claude: "Be rigorous and objective. Acknowledge uncertainty where it exists."

The report format gives that instruction places to show up. The verdict can be UNVERIFIABLE, which the command defines as a claim that cannot be confirmed with available sources, and the confidence line can read HIGH, MEDIUM or LOW. When he runs `/fact-check` on the disputed attribution, those are the two lines to read for signs of doubt.